**Q: I thought you could only hook Claude up to work software. Is that still how it is?**

That was changed on April 23, 2026, when Anthropic announced that it was expanding connectors in the Claude apps beyond work tools. A connector links an outside service to Claude so that Claude can access it on your behalf. Alongside the work tools people already used, the announcement added apps for everyday life, the kind used throughout the week. Anthropic's headline examples were AllTrails, Instacart, Audible, Tripadvisor and Intuit TurboTax, and it named further apps as part of the same expansion.